**Q: I'm new to Anthropic's Small Business plugin. Can the business pulse run on a schedule, and what are my options?**

The business-pulse skill has two scheduled presets, named Monday and Friday. The Monday preset is set for the start of the week and produces a full, forward-looking pulse covering what's coming and what needs attention. The Friday preset is set for the end of the week and produces a recap of what moved, what closed, and what slipped. One looks ahead to the week and the other looks back on it. Both come from the same skill, which frames the report differently depending on the preset.